**Getting a design or document while working in Claude Code**

Need a written doc in the middle of a Claude Code session? Ask Claude for it. Terminal users receive a link for viewing the doc on the web, while desktop users see it appear in the side panel. For a design, type `/design`, the Claude Code command for Claude Design. Both designs and docs are kinds of artifacts, and any plan that comes with Claude Code supports artifacts there.